**A teammate says `tiktoken` is the standard tokenizer for every LLM, so we run our Japanese docs and source files through it before sending them to Claude. Any problem with that?**

There is, and your inputs are the worst case. `tiktoken` is OpenAI's tokenizer, and it shouldn't be used to count Claude tokens. On typical text it comes in about 15-20% under Claude's real count, and on code or non-English input it undercounts by much more. Japanese documents and source files both fall in that second group. Replace it with the Claude API's `count_tokens` endpoint (`POST /v1/messages/count_tokens`), passing the model ID you use for inference, since the counts are specific to each model.